`claude-opus-4-7` and `claude-opus-4-8`, the IDs of Claude Opus 4.7 and Claude Opus 4.8, can be replaced by `claude-opus-5-6` at a lower cost per token. Behavior shifts along with the price. On Claude Opus 5.6, thinking is always on, the default effort sits lower than on either older model, and a Messages API request can't force a tool call. These three are not the complete list of changes for the two models.